**Q: What does policy-monitor in the privacy-legal plugin say about consent screens and notices like HIPAA's?**

Both need to line up with the privacy policy, according to the skill in anthropics/claude-for-legal. In-product consent flows are the screens where users make data-use choices: onboarding consents, settings toggles and "we've updated our policy" dialogs. The skill's reasoning is that the policy says what the company does while the consent flow says what the user agreed to, so the two should match.

Sector-specific notices are treated as a separate surface. The skill names GLBA privacy notices, HIPAA NPPs (Notices of Privacy Practices), FERPA directory notices and COPPA direct notices, and says they have their own update obligations and their own consistency requirements with the general privacy policy.